A vinyl-record shop has one MCP server that searches its stock, plus a tunnel token and certificate already prepared by hand. Its developer wants the shortest configuration that lets Claude reach it.

The Anthropic Helm chart for MCP tunnels (Claude Platform, research preview) ships a default file to start from:

```bash
helm show values \
  oci://us-docker.pkg.dev/anthropic-public-registry/charts/mcp-tunnel \
  --version 2.1.0 > values.yaml
```

Manual provisioning then needs five settings: setup disabled, the two Secret names, the tunnel domain and the routes.

```yaml
setup:
  enabled: false

external:
  tunnelTokenSecretName: mcp-tunnel-token
  serverCertSecretName: mcp-tunnel-cert

gateway:
  config:
    tunnel_domain: YOUR_TUNNEL_DOMAIN_HERE
    routes:
      search: http://search-mcp.internal:8080
```

She replaces the placeholder with the domain from the tunnel's Claude Console detail page. Each route key becomes a subdomain, so Claude reaches the shop's server at `search.<your-tunnel-domain>`.